The key form that Claude shows at claude.ai/code is the place to enter a key Claude asks for while setting up a Claude Code cloud environment. Submitting the key through this form saves it as a network secret, which is an API key or token stored outside the session's VM and added to requests by Anthropic's agent proxy. Use the form, and don't paste the key into a message.